**To swap in a different spending limit, do I delete the old budget first and then attach a new one?**

No, that order would leave the session uncapped for good. In Claude Managed Agents (beta), a session whose budget has been removed can never be given a new one. Change the existing budget in a single update, as in this Python call:

```python
updated_session = client.beta.sessions.update(
    session.id,
    budget={
        "type": "limit",
        "max_list_cost": {"amount": "500", "currency": "USD"},
    },
)
print(updated_session.budget.max_list_cost.amount)  # 500
```

The `amount` is a whole number of US cents written as a string, so `"500"` is $5. The new cap must be strictly greater than the list cost that the session has already consumed, or the update fails with a 400 error.